**Q: Does the token total in Claude Code's Stats panel include cached tokens, or just what I send and receive?**

It includes them, starting with Claude Code 2.1.221. That release, dated August 4, 2026, improved the Stats panel so that cache tokens count toward its token totals. It also provided a breakdown into four categories: input, output, cache read and cache write. To see only input and output tokens, read those two categories in the breakdown instead of the total. Keep the change in mind when comparing figures over time, because a total shown by an earlier version left cache tokens out and so measured something different.